**Respond automatically** is a Claude Tag channel setting in Slack that comes with one behavior to know about. If Claude hasn't posted in such a channel for a while, it may stop reading new messages there, apart from threads it is already part of. Mentioning `@Claude` gets its attention again. The behavior is limited to channels with this setting that aren't attached to on-call.